A general counsel lists the bodies she follows: the FTC, the SEC, a state attorney general and a European data protection authority. She asks which of them will show up without effort on her part. The coverage note in `/regulatory-legal:cold-start-interview`, the setup skill of the Regulatory Counsel plugin in Anthropic's claude-for-legal repository, answers in three tiers.

The plugin has structured feed support for US federal agencies (through the Federal Register API), the SEC, the FTC and the CFPB. State regulators and EU data protection authorities (DPAs) have no automatic feed; they are supported via RSS URLs the user provides or by manual entry. Non-US regulators outside the EU DPA table require manual entry or user-provided feeds.

Her FTC and SEC entries therefore have structured feeds, while the state and EU entries need an RSS URL from her or manual entry.